**Determinism in the keep-tail thinking strip**

The keep-tail thinking strip removes thinking from turns that a client retains verbatim after compacting a Claude API conversation on a preserved-thinking model such as Claude Fable 5.2. It should be a deterministic function of the stored compacted transcript: every assistant turn older than the compaction boundary goes out without thinking. The same bytes are then sent on each later request and after a restart. A harness that re-derives its transcript from a store still holding the thinking needs a recorded marker to reach the same output.